**Two listeners compared: screen sharing and audio in the Zoom Windows Meeting SDK**

A listener in the Zoom Windows Meeting SDK is a class that receives event callbacks for one feature. The architecture guide in the Zoom plugin of anthropics/knowledge-work-plugins shows several, and two of them set side by side show what stays constant from feature to feature.

| | `ShareEventListener` | `MuteBotAudioListener` |
|---|---|---|
| Header | `meeting_sharing_interface.h` | `meeting_audio_interface.h` |
| Base interface | `IMeetingShareCtrlEvent` | `IMeetingAudioCtrlEvent` |
| Overrides shown | `onSharingStatus` | `onUserAudioStatusChange`, `onUserActiveAudioChange`, `onHostRequestStartAudio`, `onMuteOnEntryStatusChange` |

The share listener only reports. Its callback has the signature `onSharingStatus(SharingStatus status, unsigned int userId)` and is pure virtual in the interface. The override logs a start message for the status `Sharing_Self_Send_Begin` and a stop message for `Sharing_Self_Send_End`.

The audio listener, part of the guide's Mute Bot example, also responds. Inside `onHostRequestStartAudio(IRequestStartAudioHandler* handler)` it calls `handler->Accept()` whenever the handler is non-null, granting the host's unmute request. Its file includes `<windows.h>`, `<cstdint>`, `<meeting_service_components/meeting_audio_interface.h>` and `<iostream>`, and it uses the namespace `ZOOM_SDK_NAMESPACE`.

Both classes rest on the same conventions. Feature headers sit in `SDK/x64/h/meeting_service_components/` under names of the form `meeting_[feature]_interface.h`, a pattern that `meeting_chat_interface.h` follows as well. Within a header, the interface named `I[Feature]Event` or `I[Feature]CtrlEvent` carries the callbacks, while `I[Feature]Controller` carries the actions and queries. A listener derives from the event interface and has to implement all of its pure virtual methods. Both examples also write to `std::cout`, in keeping with the guide's advice to add logging that reveals when events fire.